While Claude builds an eval for a Claude-powered app, most decisions take a click on a multiple-choice option. Work pauses for a written answer at just two moments: when the test inputs are proposed and when the grading method is proposed. Building continues only after the user gives an explicit yes to each. These mandatory pauses are the sign-offs of `/claude-api build-eval`, the eval-building command of the `claude-api` skill.